Kenji writes tender documents against fixed submission times, and being paused by Claude on the final evening once cost him hours. He is on a paid Claude plan and would accept paying extra to keep going.

Usage credits fit that need. He enables them in Usage settings. From then on, reaching any five-hour session limit or any of his weekly limits does not stop his work, because his requests switch to pay-as-you-go pricing charged against usage credits.

Two conditions can still end the run. Requests keep working until he reaches his monthly spend limit, or until his usage credit balance runs out while auto-reload is off. Before a deadline, Kenji should therefore look at how close he is to the monthly spend limit and, if auto-reload is off, how much balance remains.